**Q: We just ran the first few steps of the Code Modernization plugin and have a pile of files. Who on the team should look at which?**

The README of Anthropic's Code Modernization plugin for Claude Code suggests a reviewer for each of the early artifacts. `PREFLIGHT.md`, which holds the five answers to the preflight questions, the scope boundary and the build checks, goes to whoever owns the build. `ASSESSMENT.md` and `REPORT.html` go to the engineering lead or the sponsor. The two topology files, `topology.json` and `TOPOLOGY.html`, go to engineers who know the system. The README lists these as suggested reviewers.